Three endpoints are listed, the first one reports `"healthy"`, and your application receives only one `check_health` request. The other two calls never happen, because the Python script that Claude wrote left its loop as soon as it had an answer:

```python
for endpoint in ["us-east", "eu-west", "apac"]:
    status = await check_health({"endpoint": endpoint})
    if status == "healthy":
        print(f"Found healthy endpoint: {endpoint}")
        break
```

This behavior is early termination, a pattern of programmatic tool calling on the Claude API, where Claude's code invokes your tools from inside a code execution container. It needs the code execution tool at version `code_execution_20260120` or later.